To find out how much memory a killed container was allowed, a responder reads one field of the service's Kubernetes deployment manifest:

```
spec.template.spec.containers[].resources.limits.memory
```

The manifest to open is the one under `infra/k8s/<service>-deploy.yaml`, and the value found there is then compared with the service's documented working set. Checking this field is step 2 of the triage in "Runbook: OOMKilled / OutOfMemoryError", a sample runbook that Anthropic provides as example data for the Claude Managed Agents cookbooks in the claude-cookbooks GitHub repository.